**Q: My Claude workspace already has a customer-managed key. Isn't that the same KMS key the Enterprise Frontier Safeguards bucket uses?**

They are two different keys. In customer-owned storage for Enterprise Frontier Safeguards (EFS, beta), the Amazon S3 bucket gets its own AWS KMS key as its default encryption key, and that key encrypts what Anthropic writes to the bucket. The customer-managed key that you attach to a workspace is separate.

The setup file, which you get from the Claude Console, creates the bucket's key as a single-region key in the same AWS account and region as the bucket, with rotation turned on. Your account administers it. Its key policy names neither Anthropic nor the IAM roles that Anthropic assumes.